Agents on a self-hosted Claude Managed Agents server have no access to `web_search` or `web_fetch` while the web tools are left unconfigured. Setting another `web_tools` key, for example `web_tools.max_content_tokens`, flips the default from `false` to `true`, so the tools become available unless explicitly disabled. The on/off setting whose default changes this way is `web_tools.enabled`, with the environment variable `CMA_WEB_TOOLS__ENABLED`.